**Fixing server-tool throttling in the Messages API**

Server-tool throttling, where tools that the API runs for Claude exceed their own rate limits, has two remedies. The client-side fix is lower concurrency, meaning fewer questions or requests in flight at once. The alternative is to contact Anthropic support for higher tool rate limits. Raising `max_retries` on the Anthropic Python SDK client does not help, because the throttled API call came back as HTTP 200 with `too_many_requests` reported as a tool-result error inside it.